While you follow a session in the web console of a self-hosted Claude Managed Agents server, the page updates with the agent's progress. At some point a tool call may wait for you, and its card then offers **Approve** and **Deny**. For as long as that call is waiting, the badge on the session reads **Idle**.